The `email-template-export` skill is part of Email Template Design – Automations.app, a plugin in the Claude marketplace. Its role, as the plugin's listing states it, is packaging. The skill puts together HTML email templates, plain text, token mappings, an asset inventory and instructions, and the listing gives the purpose as reuse or custom HTML import.